# Worked example: connecting a Claude Agent SDK agent to an inventory service

A developer using the TypeScript Claude Agent SDK wants an agent that can query an external inventory service, consult a long guide to the service's data model, and report its tool activity.

**Step 1: tool access.** Claude needs to call the service in a structured way, which is the job of MCP. The developer configures it with the `mcpServers` parameter.

**Step 2: the guide.** Only some tasks need the data model guide, so it becomes a skill, a markdown file the agent loads when relevant. The developer saves it as `.claude/skills/<name>/SKILL.md`, includes `"project"` in `settingSources`, and sets the `skills` option. If a `tools` list is also passed, it must include `"Skill"` so Claude can invoke skills.

**Step 3: reporting.** The developer adds a filesystem hook, which is a hook defined in `settings.json` and loaded through `settingSources`. Five types are available. A `"command"` hook runs a shell script, an `"http"` hook POSTs to an endpoint, and an `"mcp_tool"` hook calls a tool on a connected MCP server. A `"prompt"` hook has an LLM evaluate a prompt, and an `"agent"` hook spawns a verifier agent. The team's activity log accepts POST requests, so `"http"` fits. Had the log been exposed as a tool on a connected MCP server, `"mcp_tool"` would have been the match.

**Step 4: a check on cost.** The agent now has three extensions enabled. Each enabled feature adds to the agent's context window, so the developer confirms that all three serve the task before adding more.